Viewing and editing a doc or tracker from Claude can happen directly on a webpage that belongs to that item. The way to get people there is to share a link to the artifact, which is Claude's name for things like documents, slide decks, and dashboards made from a chat. A person's plan determines which artifacts they can make and share.